After typing a one-line request, a grant writer at a regional museum got back a draft that he had to rebuild almost entirely. He can't tell whether he chose the wrong job to delegate or simply asked badly. Both questions are on the agenda of Anthropic's on-demand webinar "Claude Cowork in an Hour: Where do I start?" For the first, it presents a few tasks worth handing off to Claude Cowork, together with the pattern that makes a task a good fit, so that viewers can spot the next ones on their own. For the second, it covers what a good ask looks like, showing the difference between a prompt that yields something usable and one that hands the work right back to the user. Anthropic says the session includes the small details that turn "here's a rough start" into "here's the thing, done."